**Q: We're going to end up with a lot of service accounts in our Claude API organization, and the short names won't tell anyone what they're for. Can I attach a note when I create one, and how long can it be?**

Yes. Create Service Account (`POST /v1/organizations/service_accounts`) takes an optional `description` body parameter for free text. Its value is a string or null, and the maximum length is 2000 characters. Unlike `name`, which must be a slug of lowercase letters, digits and hyphens, the description is free-form.

```json
{
  "name": "ci-deploy-bot",
  "description": "Runs deployments from the CI pipeline"
}
```

The returned `ServiceAccount` object has a matching `description` field, also a string or null.